One workspace per request is the rule in a Claude Console organization, the kind of organization for building with the Claude API. Every request to Claude runs in a single workspace, either the default one or one that the organization added. Any files and batches that the request creates remain in that same workspace. This holds even though a Developer API key may be able to call Claude in several workspaces.